**The bundled Claude Code binary in the Agent SDKs**

The native Claude Code binary ships inside both the TypeScript and the Python Claude Agent SDK for most installs. It is the `claude` CLI that the SDK spawns as a subprocess, and that spawned CLI needs no separate Node.js install. The bundling does not cover every case: some installs need a separate native Claude Code install.